**Replacing "Custom Sonnet model" in Claude Code's `/model` picker**

A description that begins `Custom Sonnet model` in Claude Code's `/model` picker is the default text for a pinned Sonnet model with no description of its own. Setting `ANTHROPIC_DEFAULT_SONNET_MODEL_DESCRIPTION` replaces it. The other families follow the same pattern: text starting `Custom Opus model` is replaced through `ANTHROPIC_DEFAULT_OPUS_MODEL_DESCRIPTION`, and text starting `Custom Haiku model` through `ANTHROPIC_DEFAULT_HAIKU_MODEL_DESCRIPTION`. Here the pin, `ANTHROPIC_DEFAULT_SONNET_MODEL`, holds a placeholder ID in `settings.json`.

```json
{
  "env": {
    "ANTHROPIC_DEFAULT_SONNET_MODEL": "your-sonnet-model-id",
    "ANTHROPIC_DEFAULT_SONNET_MODEL_DESCRIPTION": "Sonnet for daily coding"
  }
}
```